`custom_id` ties each Claude Message Batch result to the request that produced it. Because a result does not include the original request, the application keeps its own store indexed by that value. A Python dict is enough:

```python
prompts = {
    "question-1": "How do I prevent buffer overflows in C?",
    "question-2": "What does a firewall do?",
}
```

With the Anthropic Python SDK, a refused result entry is then matched to its text with `prompts[entry.custom_id]`, and that text is used to rebuild the request for another model.